**Q: Which Claude model does the Cookbook's LlamaIndex routing example run on, and how is it instantiated? I want to match it exactly.**

It runs on Claude Opus 5.5. The Claude Cookbook RouterQueryEngine notebook (March 1, 2024) creates the LlamaIndex LLM in Python like this:

```python
from llama_index.llms.anthropic import Anthropic
llm = Anthropic(model="claude-opus-5-5")
```

Two details matter when you copy it. The `Anthropic` class here is imported from LlamaIndex's own module, `llama_index.llms.anthropic`, which the notebook gets by installing `llama-index-llms-anthropic`. The model is chosen through the `model` argument, and the identifier for Claude Opus 5.5 is `claude-opus-5-5`, written with hyphens.